Before writing the hand-off script for a parade-float design agent, a developer needs to know what the script will be told about each job and what it won't.

In Claude Managed Agents (beta), `ant beta:worker poll --on-work <script>` calls the script for every work item that it claims from a `self_hosted` environment's queue. Input arrives two ways. The work item comes as JSON on standard input, and session details come as environment variables:

```bash
#!/bin/bash
work_item=$(cat)
echo "session: $ANTHROPIC_SESSION_ID"
echo "work item: $ANTHROPIC_WORK_ID"
```

One variable is missing from what the poller supplies. `ANTHROPIC_WORK_SECRET`, the work item's secret for its session, is not set by the poller. The developer has to forward that secret herself and can't count on inheriting it.